**Cleanup job fails on one step: deleting a Bundle credential returns `claude_tag_credentials_not_enabled`. Workaround?**

Have an organization owner delete the credential in claude.ai. The Claude Tag API returns this `403` error when you try to delete a credential from a Claude Tag Bundle and your organization can't use the credential endpoints. The message names the same fix:

```text
Bundle Credentials are not enabled for this organization; an organization owner can delete the credential in claude.ai
```

Your job can report the credential to an owner and move on to its other steps. The API is in beta and limited to Claude Enterprise organizations.